**My Python loop saves only the text and tool_use parts of Claude's reply before the next call. I just turned on progress updates. Is that still enough?**

No. Put the complete response back into `messages`, thinking blocks included. Progress updates are the short notes that Claude writes between tool calls, and each one arrives as its own thinking block. On the Messages API you see them with the beta setting `thinking.display: "updates"` and the `thinking-display-updates-2026-08-18` beta, on models such as Claude Opus 5.5.

The text that you print from such a block is a summary. The block itself is what hands Claude its full note on the following request, so return it just like any other thinking block. With the Python SDK:

```python
messages.append({"role": "assistant", "content": response.content})
```